**`tool_removal` entries in a compaction block**

`BetaResponseToolRemovalBlock` (`type: "tool_removal"`) is an entry in the `tool_changes` array of a `compaction` block, the beta Messages API block whose summary stands in for earlier messages. Under the compact-2026-09-04 beta, the entry records a tool that the compacted range withdrew: one from the request's `tools`, an MCP tool, or an MCP toolset. Send it back unchanged. An example with an illustrative tool name:

```json
{"type": "tool_removal", "tool": {"type": "tool_reference", "name": "find_item"}}
```